**Generative AI: what it is, and what follows from how it is made**

Generative AI is artificial intelligence that creates new content. It produces text, images and code rather than only retrieving or analyzing data that already exists. This difference is the starting point of "AI capabilities and limitations," a lesson with a 12-minute video in Claude Academy's AI Fluency for K-12 Educators course. The lesson teaches learners to define generative AI and distinguish it from other AI types, to recognize its key characteristics and technological foundations, and to identify its major capabilities and limitations.

Two steps explain much of the technology's behavior. The AI is first trained on massive amounts of text, and it is then refined to follow instructions. That process is the reason generative AI can discuss almost any topic. It is also the reason the AI can sound confident when it is wrong, so an assured tone is not evidence that an answer is correct.

Current generative AI has three major capabilities:

- versatility across tasks
- conversational awareness
- the ability to connect with external tools

It also has four major limitations:

- knowledge cutoff dates, which can leave time-sensitive information stale
- the potential for hallucinations, such as a recommended resource that does not exist
- context window constraints
- challenges with complex reasoning

Both lists describe generative AI as it currently stands. Understanding the two together makes a person a better collaborator with AI.